Lena switched off Auto mode for her whole company, yet her proxy logs still show requests that carry folder paths and a user name to the inference provider. She runs Claude Desktop on third-party inference (3P) with Amazon Bedrock and looks for a setting she missed.

There is none to find. From Claude Desktop 19.39161.1 on, a Claude tab session in **Manual** mode asks the inference provider to review Claude's shell commands and the sub-agents that Claude starts, even with `autoModeEnabled` set to `false`. Scheduled task runs and chats with advanced file analysis on are included. Each request of such a session describes it to the provider, and no Claude Desktop setting disables the review. On earlier models (the Claude 3 models including 3.5 and 3.7, Claude Opus 4 and 4.1, Claude Sonnet 4 and 4.5), the main conversation doesn't ask for it.